**Q: Canopy's spec lets you type a query-style filter and save it under a name for later, if I remember properly?**

That's right. The search scenario in prompts/canopy/BUILD_PLAN.md, which specifies the Canopy project management app in the archived anthropics/riv2025-long-horizon-coding-agent-demo repository, opens the advanced filter and enters this query:

```
priority = High AND labels = "urgent"
```

The tester saves it as "High Priority Urgent" and reopens it from the sidebar or a dropdown. Two other ways of finding issues are tested earlier in the scenario. Cmd+K opens a global search that must match a partial issue summary, and the Backlog has a quick filter, where searching "frontend" must show only the labeled issues.